`ActionTemplate`, `ActionContext` and `ActionResult` are the three types that action templates import in the email-agent demo of Anthropic's claude-agent-sdk-demos repository. Action templates are TypeScript files defining one-click email operations. `ActionTemplate` is the template metadata and parameter schema, `ActionContext` is the runtime context with all capabilities, and `ActionResult` is the return type of the handler function. The action-creator skill says to always import them from "../types":

```typescript
import type { ActionTemplate, ActionContext, ActionResult } from "../types";
```